**How Claude normalizes the MCP server URL for OAuth**

During connector OAuth, Claude identifies an MCP server to the authorization server with a normalized URL, which can differ from the text a user typed. The scheme and host are lowercase, and a trailing slash, a fragment and a default port are all absent. A path such as `/mcp` in `https://your-server.example.com/mcp` stays in place. This canonical form travels on authorization and token requests as the `resource` parameter defined by RFC 8707.